To see how Poptin email campaigns performed against one another, a user needs their opens, clicks, delivery, bounce and opt-out metrics compared. Breakdowns by link and the timing of engagement belong to the same analysis. In the Email Campaigns - Automations.app plugin, listed on the Claude marketplace, this comparison is the job of the skill called `analyze-poptin-campaign-performance`.